**Q: Self-hosted runner prints a git proxy warning per session after upgrading Claude Code. Why?**

That warning arrived in Claude Code 2.1.267, released September 9, 2026, which changed two things about the self-hosted runner's `--use-anthropic-git-proxy` flag. First, use of the flag became something the runner reports to the server at registration. Second, the runner began printing a warning for each session that still clones through the legacy git proxy.

Seeing the message repeatedly therefore doesn't mean one warning is looping. It is printed once per affected session, and each one tells you that this session cloned through the legacy git proxy. To trace it, check whether your runner is started with `--use-anthropic-git-proxy`.